Nicole Judson, Influencer Marketing Manager at Miro, told Anthropic that her trust in Claude Cowork's output has two grounds. She knows she has built in a high level of specificity, and humans never leave the loop. She summed up the division of labor this way: "Cowork handles the volume, but every high-stakes call still comes to me." Judson gave this answer when asked how quality and trust stay high as more people at Miro build their own workflows.